Kofi is building a search box for a library catalogue. Each time a patron changes the query, the app sends a new request to Claude, and the earlier request is no longer wanted. With version 0.5.4 of the Anthropic TypeScript SDK, his workaround is to let old requests finish and throw their answers away.

The feature that fits is the `signal` request option. Version 0.5.5 of anthropic-sdk-typescript, released on 2023-07-13, added client support for passing it. A signal is an object that can be aborted to say that a request should be cancelled. Kofi upgrades to 0.5.5 or later, passes a `signal` with each request, and aborts it when the query changes. One later behavior matters to him: version 0.5.8, released on 2023-07-22, made streaming requests throw an error immediately if the signal passed in is already aborted.